# Version and surface checklist for Claude Code mods

A Claude Code mod draws with elements such as `Box`, the flex container that lays out children in a row or column, and `Text`, which draws a styled string. Both work everywhere, but some of their props depend on the release, and the graphic elements depend on the app.

| Feature | Minimum Claude Code version |
| :- | :- |
| Spacing step names, `'xs'` to `'xl'`, for props such as `columnGap` and `padding` | v2.1.299 |
| `Text` props `size`, `weight`, `mono`, `tabular` | v2.1.299 |
| `overflowX` on `Box` | v2.1.326 |
| `maxLines` and `wrap: 'clip'` on `Text` | v2.1.326 |
| Theme `sound` (Desktop app's Code tab only) | v2.1.329 |
| `Image` in the Desktop app's Code tab | v2.1.337 |

On a release before v2.1.299, a tree that uses a step name or one of those four `Text` props doesn't draw. Spacing props also accept a number, as in `columnGap: 2`. For `Text`, the other choices include `color` (a theme key or a color such as `'red'`), `bold`, `dimColor`, `italic`, and the `wrap` values `'wrap'`, `'truncate'`, `'truncate-start'`, `'truncate-middle'`, and `'truncate-end'`.

An old version shows up differently for sound. The title bar has no speaker button, and the call fails with an error such as `theme.set does not know the attribute "sound"`. Check `/status` in the Code tab, update the Desktop app, and start a new local session. A mod that never loaded also leaves the button missing.

Graphics depend on the surface:

- `Shader`, a backdrop drawn on the GPU over an `Svg`: Desktop
- `Svg`: Desktop and VS Code
- `Raster`, a grid of colored cells: terminal
- `Image`: terminal and Desktop